**Q: In the old Claude Science app I used `/btw` constantly to ask a quick side question while something was running. Where is it in Claude?**

It isn't there yet. Side chats from the standalone Claude Science app, including `/btw`, aren't available in Claude Science in Claude. Anthropic says it is exploring ways to let you break in without stopping Claude's work.

Your existing side chats don't transfer either when you add your app work to Claude; they stay where they are. If you still have access to the standalone app, copy out any side chat text you want to keep.